Facing an unfinished wrapper class, Jonas, a freelance developer building a document helper for an architecture studio, lists a dozen methods he might add for talking to his tool server. He wants to know the smallest set that gets tools working with Claude.

The Claude Academy course "Introduction to Model Context Protocol" starts its custom Model Context Protocol (MCP) client class with two essential functions. `list_tools()` gets all available tools from the MCP server, and `call_tool()` executes a specific tool on the server. Both use the session, the MCP Python SDK's connection to the server:

```python
async def list_tools(self) -> list[types.Tool]:
    result = await self.session().list_tools()
    return result.tools

async def call_tool(
    self, tool_name: str, tool_input: dict
) -> types.CallToolResult | None:
    return await self.session().call_tool(tool_name, tool_input)
```

These cover the two jobs Jonas's app has: collecting tools to send to Claude, and running the ones Claude requests.